EFS stands for Enterprise Frontier Safeguards, a beta program from Anthropic that gives eligible organizations Zero Data Retention (ZDR) when they use Claude's most capable models. Anthropic does not retain the prompts or the responses of an organization on EFS. Sealed Safety Data is written instead to storage that the organization owns. The program has two parts, and both are included: customer-owned storage, and review of Safety Cases carried out by people who work at the customer's organization.